**Where to put git identity so the runner doesn't wipe it**

Lars noticed that the git name he set for the runner's user kept vanishing. He moved it from `~/.gitconfig` to `~/.config/git`, and it vanished from there too.

His Claude Code self-hosted runner (public beta, Team and Enterprise plans) uses `--use-anthropic-git-proxy`, the Anthropic git proxy, which deletes and replaces that user's global git config without backup. Global config means all three of `~/.gitconfig`, the file named by `GIT_CONFIG_GLOBAL` if set, and the whole `$XDG_CONFIG_HOME/git` directory, by default `~/.config/git`.

Settings that aren't secret, such as identity and `safe.directory`, belong in the system git configuration:

```dockerfile
RUN git config --system user.name "Claude" && \
    git config --system user.email "noreply@anthropic.com"
RUN git config --system --add safe.directory '*'
```

The runner should run as a dedicated user or in a container.